`disableArtifact` is a deprecated Claude Code setting; its replacement is `enableArtifact`. Both concern the Artifact tool, which publishes session output as a private web page on claude.ai. Claude Code still honors `disableArtifact: true` and treats it as equivalent to `enableArtifact: false`. The opposite value has no effect, because Claude Code ignores `disableArtifact: false`. To leave the Artifact tool on, remove the `disableArtifact` key from the file.